During day-long sessions in Claude Code, Fatima likes to save a snapshot of her working notes just before the conversation's context gets compacted, and to log a line once that has finished. Guessing the moment by eye has failed more than once.

A pair of hook events marks both sides of the process. Hooks are shell commands, HTTP endpoints, MCP tool calls, LLM prompts or subagents that Claude Code executes automatically at specific lifecycle points. `PreCompact` fires before context compaction. `PostCompact` fires after context compaction completes.

Fatima registers her snapshot script as a command hook on `PreCompact`, since it must run ahead of the compaction. Her logging script goes on `PostCompact`, where the compaction is already complete. Each script receives JSON context about its event on stdin.